`CLAUDE_CODE_CONFIG_LOCK_WAIT_MS` is a Claude Code environment variable, available in v2.1.318 or later, measured in milliseconds. It governs how long a command that adds or removes a `user` or `local` scope MCP (Model Context Protocol) server, for example `claude mcp add`, keeps trying to get the lock on `~/.claude.json` before failing. Unset, the wait is about 10 to 20 seconds. A value shorter than that wait changes nothing.

```bash
export CLAUDE_CODE_CONFIG_LOCK_WAIT_MS="60000"
```